**What Claude for Intune is and who can use it**

Claude for Intune is a managed version of Claude for iOS. It is built for organizations that manage mobile devices with Microsoft Intune, including those that let employees work from personal iPhones and iPads. It is a separate app from the standard Claude app. Both are listed on the App Store, where Claude for Intune carries the name "Claude Intune".

Two Microsoft features work with the app. The first is Intune app-protection policies, which IT teams can apply to Claude for Intune on company-owned iPhones and iPads and on employee-owned ones. The second is Microsoft Entra Conditional Access, which the app also supports.

Microsoft is the only way to sign in. Employees select "Continue with Microsoft", and Claude for Intune offers no other sign-in method. That sign-in depends on a step that Anthropic performs: before employees can sign in, Anthropic must enable Microsoft sign-in for the organization's email domains. An admin requests this by contacting the Anthropic account team or support and naming the email domains that employees use to sign in.

Several baseline requirements decide whether an organization can set the app up:

- The organization has an Enterprise plan.
- The organization uses Microsoft Intune, and the person doing the setup has access to the Microsoft Intune admin center.
- Devices run iOS or iPadOS version 18.0 or later.
- Each employee who will use Claude for Intune has a Microsoft Intune license.

Setup also requires admin consent from an admin in the organization's Microsoft Entra tenant and an app-protection policy that includes the app and is assigned to all of its users.